Fatima maintains the firewall at a manufacturing plant, where outbound connections are blocked unless someone lists them. She has already allowed `claude.ai`, `api.anthropic.com`, and `platform.claude.com`, and she wants to know what else to open before the purchasing team starts using Claude in their browsers.

Those three endpoints carry the chat traffic of Claude in Chrome, the browser extension that lets Claude read, click, and navigate websites. The extension makes two other kinds of connection. It connects to the same bridge endpoint that Claude Desktop uses:

```
wss://bridge.claudeusercontent.com
```

It also connects to standard telemetry services. In restrictive network environments such as Fatima's, these connections need to be allowed, so she adds the bridge endpoint and the telemetry services to her rules alongside the three chat endpoints.